**Q: Quick check on file transfer in the Zoom Video SDK for Linux: sending and receiving use different interfaces?**

Yes, they do. `IZoomVideoSDKSendFile` is the send file interface, and `IZoomVideoSDKReceiveFile` is the receive file interface. A third class, `IZoomVideoSDKFileTransferBaseInfo`, holds the file transfer base info. These three classes are the whole "File Transfer" category in the Zoom Video SDK Linux API reference, which is included in the video-sdk skill of the partner-built Zoom plugin in the anthropics/knowledge-work-plugins GitHub repository.